**Q: Could someone show a full egress block for a Claude Enterprise MCP tunnel Helm install that sits behind a forward proxy, and explain each part?**

A: Include `networkPolicy` only if you use the chart's egress policy. Otherwise, leave it out of `values.yaml`. With the policy, it looks like this:

```yaml
networkPolicy:
  egress:
    enabled: true
    anthropic: {port: 3128, cidrs: [10.20.0.15/32]}
    mcpServers:
      - {labels: {app: docs-mcp}, namespace: docs, port: 8080}
      - {cidr: 10.0.12.7/32, port: 9000}
```

Despite its name, `anthropic` holds your forward proxy's port and IP ranges in this setup. `mcpServers` lists your own MCP servers, here once by labels and namespace and once by IP range.

Watch the default rule that allows pods in the release's namespace: the first `mcpServers` entry ends it. Any MCP server in that namespace therefore needs an entry too.